**Q: Debugging failed Claude calls in Go is slow going for me. Does the SDK expose a request ID on errors, or any logging or JSON helpers I might have missed?**

Yes, the Anthropic Go SDK (anthropic-sdk-go) gained several over time. Version 1.5.0 (2025-07-03) added `RequestID` to API errors and a debug log helper, which are the two most relevant to your problem. That release also added an escape hatch for null slices and maps.

Two JSON-related additions came afterward. Version 1.8.0 (2025-08-08) added support for optional JSON HTML escaping, and version 1.20.0 (2026-01-29) added the `param.SetJSON` helper. All of these are in place by 1.20.0.